Every night a recurring job in Claude Code tidies up a data analyst's reports by calling one of his skills. One morning the job had not finished, because it was waiting for permission to run the skill.

His skill declares `allowed-tools`, and Claude Code 2.1.325 changed scheduled tasks and `/loop` to ask before running any skill that declares `allowed-tools` or hooks. With nobody at the keyboard, the question simply waits. To let the skill run unattended, he adds a `Skill(name)` entry to `permissions.allow`, using the skill's own name:

```json
{
  "permissions": {
    "allow": ["Skill(tidy-reports)"]
  }
}
```

The same rule covers a skill run from `/loop`.